**The Argo CD steps for running tunnel setup again**

The Argo CD procedure for rerunning setup on a Claude Enterprise MCP tunnel has up to three steps. First, set:

```yaml
setup.skip: false
```

Second, start a full sync; if a sync has already failed, start it as the fix for an Argo CD sync that fails at setup describes. Third, for installs that use your own certificate authority (CA), return `setup.skip` to `true`. Keep the `mcp-tunnel` Secret throughout, because it can hold a CA already on the tunnel.